**claude-sonnet-5 on the near-tie crossing question**

claude-sonnet-5 answered the Claude Cookbook's near-tie line-crossing question correctly only once in 10 attempts, even with the zoom tool available. The question asks which of two chart lines about 8 pixels apart is higher, and it is tuned for claude-fable-5, the strongest chart reader in the cookbook's benchmark. Smaller models missed it much more often. The zoom tool, which crops and magnifies an image region, recovers the pixels, but the judgment still depends on the model's visual reasoning.